**Pod Sandboxing node pool on AKS for Managed Agents**

Pod Sandboxing is the node pool feature that self-hosted Claude Managed Agents requires on Azure Kubernetes Service (AKS). The pool is labeled `cma.anthropic.com/sandbox-node=true` and tainted `cma.anthropic.com/sandbox-node=true:NoSchedule`. The values file names the cluster's network policy engine, one of `cilium`, `calico` or `azure`:

```yaml
platform: aks
aks:
  networkPolicy: cilium
```

Only `cilium` supports the `closed` and `gateway` egress modes, which also need LocalDNS off and extra setup described in the release archive's documentation. Other engines stay on `egress.mode: publicInternet`. Test the chart on the cluster before agents do real work there.